**A tab report that contradicts itself**

Listing `tab-2` twice, flagging two tabs as active, listing tabs with none active, or announcing that `tab-3` opened when the inventory stops at `tab-2` are all inconsistencies the Claude API catches. A field longer or larger than its limit is caught as well. Each produces an `invalid_request_error` before Claude runs, and the fix is to correct the block. These checks apply to every `browser_state` block, where applications using the browser use tool (`browser_toolset_20260801`) describe their tabs.